**Q: If `gh pr review` prints nothing during the claude-cookbooks `review-pr-ci` command, that means it failed and Claude should try again, doesn't it?**

No, the command says the opposite. The `review-pr-ci` file in anthropics/claude-cookbooks, which reviews a pull request and posts the review to GitHub in CI or other automated environments, ends with a note marked Important: "The `gh pr review` command produces no output on success. Only run this command once - do not retry if there is no output, as that indicates success." According to that note, silence from `gh pr review` is the sign that the review was posted. Claude is told to run the command a single time and to leave it at that when nothing is printed.